# How to report a skipped question from AskUserQuestion (TypeScript Agent SDK)

`AskUserQuestion` is the built-in Claude Code tool that puts clarifying questions to the user while the agent is running. An application built on the TypeScript Agent SDK passes the user's response back through the return value of its `canUseTool` callback. These steps cover a user who chooses not to answer.

**1. Read the questions.** The input has the type `AskUserQuestionInput`. Its `questions` array is required, and every entry holds `question`, `header`, the boolean `multiSelect` and a list of `options`. An option has a `label`, a `description` and optionally a `preview`. The input may also carry `answers` (`Record<string, string>`), `annotations` (entries with optional `preview` and `notes`) and `metadata` (with an optional `source`).

**2. Describe the skip in words.** Put a sentence about the skip into `answers`, using the question's text as the key.

**3. Check the capability.** Look at `SDKSystemMessage.capabilities`. Continue to step 4 only if it lists `ask_user_question_unanswered_v1`. Otherwise, leave `unanswered` out.

**4. Mark the question as unanswered.** Add `unanswered` to the skipped question's entry in `updatedInput.annotations`. This is what lets a skip be told apart from a real answer in the `tool_use_result` field.

**5. Return `allow` with the updated input.** When the capability is listed, the return value looks like this:

```typescript
return {
  behavior: "allow",
  updatedInput: {
    questions: input.questions,
    answers: { "Which database should I use?": "The user skipped this question" },
    annotations: { "Which database should I use?": { unanswered: "skipped" } }
  }
};
```

The original `questions` go back unchanged, and both maps use the same question text as their key.